# Pairing session: deferring a browser toolset

Two developers are adding tool search to a Claude Messages API agent. Tool search is a server tool that loads deferred tool definitions on demand. The agent also declares `browser_toolset_20260801`, a client toolset whose one `tools` entry stands for several member tools.

**Ines:** I'd put `defer_loading` at the top of the browser entry and be done.

**Marek:** That comes back as an `invalid_request_error`. The flag belongs to each member, inside `configs`.

**Ines:** Then I'll defer the members we rarely use and load the others up front.

**Marek:** Same error. Tool search pulls the toolset in and expands it as a single definition, so all enabled members have to agree on `defer_loading`. The computer use toolset follows that rule too.

**Ines:** All deferred, then. How does Claude find them?

**Marek:** Only through a tool search tool that is in the same request and isn't deferred itself.

**Ines:** I see two types, `tool_search_tool_regex_20251119` and `tool_search_tool_bm25_20251119`. Is BM25 the replacement?

**Marek:** No. They're two search algorithms that shipped together, and neither supersedes the other. You can also write `tool_search_tool_regex` or `tool_search_tool_bm25` without a date, and each alias resolves to the latest dated version.

**Ines:** Our prompt-cache breakpoint is on the browser entry right now.

**Marek:** Move `cache_control` to a tool that isn't deferred. Deferred definitions aren't part of the cached prefix, so an entry whose members defer shouldn't carry the marker.